A rule about one package's stack belongs next to that package's code, as in this `packages/api/CLAUDE.md`:

```markdown
Write database queries with the Knex query builder. Never put raw SQL strings in route handlers.
Never edit a migration after it has merged. Add a new migration instead.
```

Commit conventions and coding standards apply everywhere, so they go in the root `CLAUDE.md`. A large single tree uses subsystems like `src/api/` or `src/db/` in place of packages. Teammates inherit the files because they are committed, and upkeep usually falls to the directory's owner. This is the common two-level split of CLAUDE.md files for Claude Code.